**Windows, Claude Code with Chrome, EADDRINUSE. Meaning?**

On Windows, EADDRINUSE in Claude Code's Chrome integration signals a named pipe conflict: some other process is already using the same named pipe, a Windows channel for communication between processes.

Two actions address it. Restart Claude Code, and close any other Claude Code sessions that might be using Chrome. To start the new session with the browser connected, launch it from your shell with the Chrome flag:

```bash
claude --chrome
```

Keep in mind that Chrome integration isn't supported under Windows Subsystem for Linux (WSL).